**Claude Code: Open in New Tab** is a Command Palette command in the Claude Code VS Code extension. Running it opens the chat panel, which is where you talk with Claude. Bring up the Command Palette with `Cmd+Shift+P` on Mac or `Ctrl+Shift+P` on Windows and Linux, then run the command from there.